An escape room booking platform wants its security lead notified only when a sign-off is new or takes a different value. A repeat save of the same answer should stay silent.

The `action` field makes this possible. In the Activity Feed of Claude's Compliance API, an `org_security_control_attestation_updated` activity tracks attestations, the values recorded for controls on the Security posture page. `attested` means that the control had no attestation and got one. `changed` is a save with another value, and `renewed` is a save with the same value.

One exception affects older data. A `changed` activity whose `created_at` is on or before October 23, 2026 (UTC) can also be a same-value save, and its `status` then equals `previous_status`. This Python filter handles it:

```python
def should_notify(a):
    if a.get("action") == "attested":
        return True
    return a.get("action") == "changed" and a.get("status") != a.get("previous_status")
```